**Q: Latency got worse right after our deploy, but the diff touches nothing related. A feature flag also ramped up in that window. My guess is the flag. Is that how the On-Call Kit reads it?**

Your guess matches it. In the kit's deploy-rollout triage reference, a fictional worked example in anthropics/oncall-kit, a post-deploy regression with an unrelated-looking deploy diff, plus a flag ramp that advanced in the same window, usually points to the flag and not the deploy. The action is to check the `flags` history for that window before blaming the deploy. The reference puts the rule bluntly: the two change feeds, deploys and flags, "are read together or not at all."